No HIPAA eligibility, and no zero data retention (ZDR) eligibility outside self-hosted Managed Agents under Legacy ZDR: those are the data handling terms for async tools (beta) in Claude Managed Agents, which let an agent reply to messages during tool calls. A developer switches the feature on when creating a session, but the terms reach further than sessions. Three endpoints are applicable, namely `/v1/environments`, `/v1/agents`, and `/v1/sessions`.